Some Claude Desktop devices do not move to the slower `staggered` update channel even when an administrator selects it. Linux machines and Microsoft Store installs are untouched by the channel setting altogether. People signed in to Claude.ai stay on `stable`, where each release is taken as it rolls out, except when their organization manages Claude Desktop from the Admin Console. These exceptions belong to the managed-configuration key `releaseChannel`.